Dmitri maintains JavaScript services for an events company. He wants one server that hears when something happens in Zoom and responds by calling Zoom back with an action. Wiring the listener and the outgoing calls separately is what he hopes to avoid.

For this shape of backend, the `zoom-general` skill lists the Rivet Event-Driven API Orchestrator. It is a Node.js backend that combines webhooks and API actions through Rivet module clients. Webhooks are event notifications delivered by HTTP POST to an endpoint. The `zoom-general` skill belongs to the partner-built Zoom plugin in Anthropic's knowledge-work-plugins repository.

The required skills are `rivet-sdk`, `zoom-oauth` and `zoom-rest-api`. The `zoom-webhooks` skill is not on this use case's list, even though the design handles webhooks. Dmitri's stack fits because the use case is defined for Node.js, so he opens `use-cases/rivet-event-driven-api-orchestrator.md`.